Three abstractors, the trained people who prepare patient records for clinical registries, may look at one cardiac case and arrive at different answers that are each defensible, because physician notes and imaging studies can disagree. Anthropic makes this observation in "How Carta Healthcare gets AI to reason like a clinical abstractor." An AI system doing such work therefore needs four abilities: reading clinical language in context, weighing evidence that conflicts across documents, applying temporal logic relative to specific procedure dates, and handling ambiguity. That list comes from Carta Healthcare's Hannah Glaser.